An agent that calls an authenticated MCP server from a Claude Managed Agents session needs a credential, and vaults provide one with auto-refresh. Vaults also hold secrets of the `environment_variable` kind, whose values are substituted at egress. The decision about which vaults to use cannot wait, since the API rejects any session update that tries to set them. Their IDs, which start with `vlt_`, are listed at session creation in `vault_ids`.